**Worked example: deriving the URL that Claude uses for a tunneled MCP server**

Priya has research preview access to MCP tunnels on Claude Platform, which she obtained through the request form at `https://claude.com/form/mcp-tunnels`. She installed the tunnel stack on Kubernetes with the Anthropic Helm chart and deployed the sample `hello-mcp` server, which listens on port 9000 and offers one tool, `hello`. She now wants Claude to reach it.

**Step 1: collect three values.** The address follows this pattern:

```
https://<route>.<your-tunnel-domain>/<path>
```

- `<route>` is a key under `gateway.config.routes` in the chart's values. For the sample server it is `echo`.
- `<your-tunnel-domain>` is the domain that belongs to her tunnel.
- `<path>` is decided by the upstream MCP server, the server sitting behind the tunnel. The sample serves at `mcp`.

**Step 2: assemble them.** The result is `https://echo.<your-tunnel-domain>/mcp`. Port 9000 does not appear in it.

**Step 3: pick what the server attaches to.** Priya's application calls the Messages API, so she uses the URL in a Messages API request. Had she been working with Managed Agents, she could have used it in a Managed Agent session, since an upstream server exposed through a tunnel can be attached to either.

**Step 4: check the conditions underneath.** The cluster needs outbound connectivity to `api.anthropic.com` on 443 TCP and to the tunnel edge on 7844 TCP and UDP, and the MCP server must be running and reachable from the cluster at its configured address. If Priya later sets `networkPolicy.egress.enabled: true` to restrict pod egress, she has to fill `networkPolicy.egress.mcpServers` with pod label selectors or CIDR ranges that cover the server. Traffic from cloudflared to the tunnel edge is allowed separately, through `networkPolicy.egress.cloudflaredEgressCIDRs`.